A logistics startup's route-planning assistant sends Claude a fixed reasoning allowance with each request. The lead developer wants a model on which the current requests keep working while the team tries the newer way of controlling how much Claude reasons.

Three models support all three controls: extended thinking (thinking type `"enabled"` with a fixed `budget_tokens`), adaptive thinking, and effort. They are Claude Mythos Preview, Claude Opus 4.6, and Claude Sonnet 4.6. On any of them, the team can run requests with a budget alongside requests that use adaptive thinking and effort, and compare the routes that come back.

On Claude Opus 4.6 and Claude Sonnet 4.6, extended thinking is accepted but marked deprecated. If the team picks one of those two, the `budget_tokens` requests are a stage in the migration, and adaptive thinking with effort is the destination.